**Q: My auth tests went red and I honestly have no idea which file caused it. Do I have to track that down before asking Claude Code for help?**

No, finding the root cause is the part you can hand over. Name the failing test file and ask Claude Code to investigate:

```
> the tests in tests/auth.test.ts are failing, can you figure out why and fix them
```

Claude Code reads the test file, traces the code path through the modules under test, and identifies the mismatch. It then proposes an edit. Once you approve that change, it re-runs the test suite to confirm the fix. This approach suits a failure whose cause isn't immediately obvious, because you don't need to identify the source file first.